**`BetaManagedAgentsMemoryPreconditionFailedErrorObject`**

`BetaManagedAgentsMemoryPreconditionFailedErrorObject` is an error in the beta Memories API for Claude Managed Agents memory stores. It comes with HTTP status 409 when a request's precondition doesn't hold for the memory's current state. Examples of such preconditions are `precondition` on an update and `expected_content_sha256` on a delete. Its fields are:

```
type: "memory_precondition_failed_error"
message: optional string
```